The spec-writing prompt in Anthropic's AI-native SDLC playbook points Claude at `intent.md`, the accepted proto-spec, names the constraints and demands flagged concerns. The playbook advises automating it in three steps. Run it by hand at first, then codify it as an organization-level slash command. After that, make acceptance of `intent.md` the trigger, using a non-interactive job that fires on the merge, runs with the organization's skills loaded and commits `spec.md` as a pull request. The product owner's first involvement is then the review.